**`<name>@synced` plugins and their dependencies in Claude Code**

`<name>@synced` is the identifier under which Claude Code loads a plugin that a user has turned on for their claude.ai account. This copy has no marketplace. If one of its dependency entries names a marketplace, Claude Code counts the entry as met in either of two cases. In the first, the dependency is installed from the marketplace that the entry names and is enabled. In the second, the user has enabled a claude.ai plugin of the same name from their claude.ai account.